How far down should Claude's effort go when the aim is a lower bill at equal-or-better quality? Not automatically to the lowest level available. Successive reductions save progressively less and make results more variable, so a search backed by an eval needs a boundary, and it takes that boundary from the eval's own run-to-run variation. Cuts to effort end within that range. The range is the noise band, and stopping inside it is the effort rule of an eval-driven cost-reduction search for a Claude-powered app.